A scripting intern at a logistics firm wants to look up one Claude project through the API. He has the project's display name and its claude.ai link open in a browser tab, and he is unsure what belongs in the request path.

The Claude Compliance API's "Get project details" endpoint, `GET /v1/compliance/apps/projects/{project_id}`, takes one path parameter. `project_id` is a string, and its value is the project ID exactly as the Compliance API's projects list endpoint returns it, such as `claude_proj_abc123`. So he first takes the ID from the list response and then places it in the path:

```
GET /v1/compliance/apps/projects/claude_proj_abc123
```

These IDs are opaque and come with more than one prefix (`claude_proj_` and `chan_` are both in use), so his script should pass along the whole string unchanged.